**Our daily Security posture re-read was down for most of a week. What start time should the next one use? And what about a brand-new install?**

The daily re-read is the 15-day look-back pass over the Compliance API Activity Feed, and you record the start time of each one that completes. If more than a day has passed since the latest recorded start, set `created_at.gte` to 15 days before that start, not 15 days before now. For example, with a latest recorded start of `2026-11-20T00:00:00Z`, send `created_at.gte=2026-11-05T00:00:00Z`.

When no start is recorded, as on a new install, set `created_at.gte` as far back as you need. The feed keeps activities for 6 years, though it holds only changes made since it began recording Security posture activities for your organization.